# Email to the PKI team: a CA for our Claude Enterprise MCP tunnel

**Subject:** New CA needed for MCP tunnel setup

Hello,

Our second install of the Claude Enterprise MCP tunnel stopped during setup with `the CA that you supply is not usable`. We supply our own certificate authority (CA) to the tunnel, and the remainder of that message names the requirement it missed. I've forwarded the full line.

What we need from you: a CA that can issue a server certificate for the whole 90 days of that certificate's validity. What happens next depends on the reason for the refusal.

- **The 90-day requirement:** We follow the procedure for replacing our own CA. If the refused CA is the one in use, we revoke nothing at this stage.
- **Any other requirement that takes a new CA:** The new CA is added to the tunnel first, and only then supplied to setup. For a first install, we would repeat **Your own CA** in the Helm or Docker Compose certificate setup with the new CA.

A tunnel holds no more than two CAs. If a new CA is required and no install uses the refused one, an Owner of our claude.ai organization revokes the refused CA before the new one is added.

Should setup instead log `maximum of 2 non-archived certificates`, we revoke an unused certificate together with an Owner, then run setup again (or add the cluster or host again, had we removed the failed install), and finish by testing the tunnel with a tool call. Please help us confirm which CA each install uses. Requests fail immediately on an install whose CA is revoked, and they keep failing until an Owner adds that CA again or we replace it.

Thanks,
Platform operations